FreeSans for body text and FreeSans Bold for headers is the font pairing that one theme in Anthropic's theme-factory skill specifies. That theme is Desert Rose, the soft and sophisticated design for elegant presentations found in the GitHub repository anthropics/skills. A heading styled with Desert Rose therefore uses FreeSans Bold, while the paragraphs beneath it use FreeSans.